# How to write Claude Desktop on 3P telemetry to a local log folder

These steps make an OpenTelemetry Collector save the logs exported by Claude Desktop on third-party (3P) as files on disk, so that usage can be analyzed later. They use the file exporter, which is included in the collector's contrib distribution. The S3 exporter from the same distribution is the alternative when you prefer a bucket.

1. **Create the folder.** Make `/var/log/claude-otlp` before you restart the collector. Grant the collector's account write access, and allow nobody else to open the folder except the people who analyze the files. The records identify users and can hold content. For a collector running in a container, place the folder on a volume that outlives the container.

2. **Add the exporter to the logs pipeline.** Replace `<days>` with the number of days to keep earlier files, and keep your existing exporters in the list.

```yaml
exporters:
  file/claude:
    path: /var/log/claude-otlp/logs.jsonl
    # Without rotation, the collector empties the file each time it starts.
    rotation:
      max_megabytes: 100  # start a new file at this size
      max_backups: 0      # no limit on the number of earlier files
      max_days: <days>    # delete earlier files after this many days
service:
  pipelines:
    logs:
      receivers: [otlp]
      exporters: [file/claude]  # plus your existing exporters
```

3. **Keep the `rotation` block.** A file exporter with no rotation settings has its file emptied at every collector start. In the block above, a new file begins at 100 megabytes, a `max_backups` value of `0` sets no cap on how many earlier files remain, and `max_days` removes earlier files once they reach that age.

4. **Restart and confirm.** Restart the collector, then have someone run a task or a Code session in Claude Desktop. Lines of OTLP JSON (the OpenTelemetry protocol's JSON encoding) are then added to `logs.jsonl`.